**Activity Feed upload events and Purview label IDs**

The Activity Feed, where upload events for files appear, can carry Microsoft Purview sensitivity label information in the Compliance API's labels beta, which Anthropic announced on Dec 9, 2026 for eligible Claude Enterprise organizations. A file's upload event can include the ID of its label. Anthropic illustrates this with a spreadsheet labeled Confidential: once someone adds it to a project, the spreadsheet's upload event can include the ID of that label.